**So I was in the browser hunting for an artifact, typed "launch deck" in the search box, and then wondered where those two words actually go. Our company has Claude Enterprise with its own encryption key.**

They travel in the request URL. Search boxes that look up items such as projects, artifacts, or members by name all work this way, whether you use them on the web or in the apps. Because the words are in the URL, they might be recorded in logs that your company's customer-managed encryption key (CMEK) doesn't encrypt.

The artifact itself is a separate matter: artifact content in conversations and in the **Artifacts** tab is encrypted with your key. The exception covers the terms you typed to find it.